**`user_location` with `allowed_domains` on a `web_search` config (Python)**

`user_location` localizes search results for a Claude Managed Agents agent (beta header `managed-agents-2026-04-01`), and it can share a `web_search` config with `allowed_domains`, which limits the tool to the listed hosts. In the Python SDK, that config goes in the `configs` list of an `agent_toolset_20260401` tool passed to `client.beta.agents.create`:

```python
client = Anthropic()

agent = client.beta.agents.create(
    name="Research Agent",
    model="claude-opus-5-6",
    tools=[
        {
            "type": "agent_toolset_20260401",
            "configs": [
                {
                    "name": "web_search",
                    "allowed_domains": ["docs.example.com", "arxiv.org"],
                    "user_location": {
                        "type": "approximate",
                        "country": "US",
                        "timezone": "America/Los_Angeles",
                    },
                },
            ],
        }
    ],
)
```